An "approve all" button in an app built on Claude Managed Agents still has to answer the waiting calls individually. Suppose the stream delivered one `agent.tool_use` event and one `agent.mcp_tool_use` event, both with `evaluated_permission === 'ask'`. The client owes two responses, one naming the first event's `event.id` and one naming the second's. The count of replies matches the count of tool-use events marked `'ask'`. Each reply is its own `user.tool_confirmation` event, with the matching `event.id` placed in `tool_use_id`.